The sf-audit skill belongs to the Cirra AI Salesforce Admin plugin in the Claude marketplace, and it runs an audit of a Salesforce org. Its listing names Apex, Flows, LWC, the data model and permissions among the domains covered, along with other domains. The amount of output depends on the scope: a full scan can produce 15 documents, and a scoped scan gives a narrower report.